A brewery's production-scheduling assistant picks its guiding model with a homemade rule: family rank first, so Opus always guides Sonnet and never the reverse. The rule produces failing requests and hides working options.

The assistant uses the advisor tool, in beta on the Messages API, where an executor model does the task and an advisor model guides it. Valid pairs are set per model version, not per family. `claude-opus-4-8` and `claude-opus-4-7` cannot advise Claude Sonnet 5.6 or Sonnet 5.5. `claude-opus-4-6` cannot advise Claude Sonnet 5.6, Sonnet 5.5 or Sonnet 5. Those pairs return a `400 invalid_request_error`. Meanwhile `claude-sonnet-5-6` and `claude-sonnet-5-5` are valid advisors for Claude Opus 4.8, Opus 4.7 and Opus 4.6 executors, so this pairing is accepted:

```json
{
  "model": "claude-opus-4-6",
  "tools": [
    {"type": "advisor_20260301", "name": "advisor", "model": "claude-sonnet-5-5"}
  ]
}
```